A developer runs a batch job that has agents clean up product catalogs for a retailer. Two things go wrong: the job never exits when the work is done, and jobs picked up by a machine that crashed stay stuck.

The job uses the work poller of a Claude Managed Agents self-hosted environment, which claims items from Anthropic's work queue for the developer's own containers. Three options in the Python SDK address these symptoms. `drain` stops the poller once the queue is empty. `reclaim_older_than_ms` re-claims items leased to a dead worker. `block_ms` controls blocking and accepts 1-999, or `None` for non-blocking polls, so a value such as 5000 is out of range.

```python
async for work in client.beta.environments.work.poller(
    environment_id=environment_id,
    environment_key=environment_key,
    drain=True,
    reclaim_older_than_ms=2000,
    block_ms=None,
    auto_stop=False,
):
    ...  # dispatch the item
```